The `budget_reached` stop reason marks a pause in Claude Managed Agents, and the session that reports it has not been terminated. It applies to sessions created with a budget. Once consumed list cost reaches the cap, the session goes idle instead of overspending, and `session.status_idle` carries this value as its `stop_reason`. The paused work can still continue: raising the budget above the consumed list cost, or removing the budget, resumes it.